Tomás is setting up interviews for an accounting firm's new hire and wants a starting point for dividing the work among colleagues. The interview guide reference in the job-post-builder skill of Anthropic's small-business plugin gives an example Interview Stage Map, a table that pairs each stage with its interviewer and the competencies it assesses. The example has four stages:

| Stage | Interviewer(s) | Competencies Assessed |
|---|---|---|
| Phone screen | Recruiter | Communication, baseline fit |
| Hiring manager interview | HM | Role-specific scope, leadership |
| Peer interview | Team member | Collaboration, working style |
| Skills/case interview | Senior IC | Technical depth, problem-solving |

Each stage covers a different pair of competencies. Splitting them this way avoids repeated questions and lets the recruiter, hiring manager, team member and senior IC compare notes on different dimensions.